**Delist plugin and Relist plugin**

**Delist plugin** removes a plugin's listing from the Claude directory. The developer opens the plugin in the developer portal at claude.ai/directory/manage and selects the command from the plugin's menu or from its **Settings** tab. **Relist plugin**, located on the **Settings** tab, asks the directory to restore the listing. These commands are for plugins; a connector is removed by email instead.